On a `403 insufficient_scope` response, the MCP Inspector reauthorizes by default. To have it throw instead, change the step-up policy in that server's catalog entry by giving `oauth.onInsufficientScope` the value `throw` in place of `reauthorize`. DPoP-bound tokens are not requested unless the entry opts in, and only the opt-in value `true` is ever saved to the file. The field for that choice is `oauth.dpop`.